A master's student has a thesis committee meeting coming up and wants something short that shows both what might fail in her project and what she'll do about it.

The risk assessment skill in Anthropic's Bio-Research plugin ends in such a deliverable: it tells Claude to produce a 2-page Risk Assessment Document. Page 1 is the Assumption Analysis Table, which lists each assumption with its type, risk score, time to test and notes, followed by a risk profile summary ending in a Green/Yellow/Red light assessment. Page 2 is the Risk Mitigation Plan, which covers the top 3 high-risk assumptions, a revised project timeline and contingency plans.

The first page names and quantifies the risk, and the second sets out the response. The skill advises candor when presenting ideas, holding that acknowledging risk makes a case more convincing, not less.